**Q: Where is the import button? I'm on Claude's legacy memory at work and I can't find it.**

Claude's legacy memory experience, still used by a small number of Team and Enterprise organizations, has two entry points on the web and Claude Desktop:

- **Through Settings:** go to **Settings > Your Claude** (or **Settings > Capabilities** in the older Settings layout), find the **Memory** section and select "Start import."
- **From the home screen:** click "Get started" on the "Import memory to Claude" card.

Either one opens the import flow, which shows a recommended prompt for exporting memory from your current AI service and a text box for the results. You're on legacy memory if you see **Memory** in **Settings > Capabilities** or a **Generate memory from chat history** setting.